**Self-test: counting and comparing Claude tokens from a repository**

A repository holds a file named `CLAUDE.md` that will be sent to `claude-opus-5-6`. Try each item before reading its answer.

**1. Name the shell command that counts Claude tokens, with its two input flags.**
The command is `ant messages count-tokens`. The model ID goes to `--model`, and the message to be counted goes to `--message`. The ID should match the model used for inference.

**2. Write a command that counts the file without pasting its text.**
Prefix the path with `@` inside the message content, then append `--transform input_tokens -r` to pick out the `input_tokens` value:

```sh
ant messages count-tokens --model claude-opus-5-6 \
  --message '{role: user, content: "@./CLAUDE.md"}' \
  --transform input_tokens -r
```

**3. The file has been edited. How many `count_tokens` calls does it take to measure the change?**
Two are needed. The Claude API's `count_tokens` endpoint is stateless and remembers no earlier request, so each version is counted by itself and the two numbers are subtracted.

**4. Using the Anthropic Python SDK, compare the committed file with the edited one.**
`git show HEAD:CLAUDE.md` yields the committed text, and the working copy is read from disk:

```python
from anthropic import Anthropic
import subprocess

client = Anthropic()
def count(text: str) -> int:
    return client.messages.count_tokens(
        model="claude-opus-5-6",
        messages=[{"role": "user", "content": text}],
    ).input_tokens

before = subprocess.check_output(["git", "show", "HEAD:CLAUDE.md"], text=True)
after = open("CLAUDE.md").read()
print(count(after) - count(before))
```

**5. The script prints a negative number. What happened?**
Since the before count is taken away from the after count, a negative result means that the edit removed tokens. A positive result means that the file grew.